**Q: Which managed settings did Claude Desktop add on December 29, 2026? I need both the MDM names and the JSON names.**

Claude Desktop v20.10192.0 (2026-12-29) added seven managed configuration keys. The MDM key name is for plist or registry deployment, and the JSON path is for local-file or bootstrap remote configuration.

| MDM key | JSON path | Type | Setting |
| - | - | - | - |
| `rateChatsEnabled` | `otlp.rateChatsEnabled` | boolean | Rate chats |
| `deniedModels` | `models.deniedModels` | string array | Disabled models |
| `mcpAppWidgetsEnabled` | `mcp.appWidgetsEnabled` | boolean | Interactive content |
| `incognitoChatsEnabled` | `workspace.incognitoChatsEnabled` | boolean | Allow incognito chats |
| `locationMetadataEnabled` | `workspace.locationMetadataEnabled` | boolean | Location metadata |
| `managedProjects` | `workspace.managedProjects` | object array | Managed projects |
| `builtinBrowserSignInCodesEnabled` | `builtinBrowser.signInCodesEnabled` | boolean | One-time sign-in codes |

Two names get shorter in JSON: `mcpAppWidgetsEnabled` becomes `appWidgetsEnabled` under `mcp`, and `builtinBrowserSignInCodesEnabled` becomes `signInCodesEnabled` under `builtinBrowser`.